**We're an accounting firm with several staff and many clients. Would everyone on the team see every client's books if we used NumbersGame MCP with Claude?**

No. The Claude marketplace listing says that NumbersGame MCP, which connects QuickBooks Online and Xero to Claude, is built for bookkeepers and accounting firms. A firm can connect several client companies under one login and then invite its team with per-user access. Each person gets access to only the companies they work on. The listing adds that a firm can keep every tool call logged, a tool call being each time Claude invokes one of the NumbersGame MCP tools, such as `create_invoice`.